**Customer-held key for EFS: who creates it and who registers it**

A customer-held encryption key under Enterprise Frontier Safeguards (EFS) on Claude Platform is a new key that lives in the customer's own cloud account. Three key services are covered: AWS KMS, Google Cloud KMS and Azure Key Vault. The customer creates the key and sends its details to the platform company, meaning the business that serves them through Claude. That company registers the key with Anthropic, and Anthropic then uses it to encrypt certain data at rest.